A user who wants to know what is going on in production, but has not learned the query language, can describe the question in words instead. From there the investigation follows an engineer's sequence: locate the datasets that matter, look at their schemas and field values, construct precise filters, and finish by searching raw events or rolling them up into trends and percentiles. Bronto's marketplace listing says Claude follows this sequence through the Bronto connector, which connects Claude directly to live telemetry.